`messages` is the body parameter of the beta Claude Messages API (`POST /v1/messages`) that holds the prior conversational turns. It is an array, and every entry must be an object with both a `role` and a `content`. The array may consist of one `user` message, or of several `user` and `assistant` messages. A single request is limited to 100,000 messages.

```json
[{"role": "user", "content": "Hello, Claude"}]
```